"If Anthropic's records point to one particular response, can we tell which dealership it was for?" The operations lead at a car-listing description generator asked this, and the developer found that the service discards everything from Claude's reply except the text.

A platform that offers Enterprise Frontier Safeguards (EFS) on Claude Platform should keep a pairing of two identifiers. Whenever a response has a message ID, the value that begins with `msg_`, the platform logs it together with the user profile ID that it sent for the customer in the `anthropic-user-profile-id` header. This applies to each response that has such an ID. The resulting log can help the vendor trace Safety Cases and Access Transparency records to a specific dealership.